`response.usage.cache_read_input_tokens` is the path to the prompt cache read count in four Claude SDKs: Python, TypeScript, Ruby and Rust. It returns the number of tokens that the request was served from the cache. The snake_case spelling is the same in all four languages, while the PHP, Go, C# and Java SDKs spell it differently. In Python:

```python
print(response.usage.cache_read_input_tokens)
```